The Access Transparency transparency log, in beta on Anthropic's Compliance API, proves only that what Anthropic committed to the log has not changed since. It does not prove that every access was recorded, and it does not prove that a recorded event accurately describes the access. The log also leaves two things unchanged: what Access Transparency covers, and when events arrive.